The Sourcegraph plugin for Claude Code comes with twelve integrated tools, according to its listing in the Claude plugin marketplace. The tools span three areas: search, code navigation and analysis. They come with the plugin's MCP connection to the user's Sourcegraph instance, which lets the user work across all their repositories directly from Claude Code.